Priya runs integration tests for an agent product built on the Claude API. Every run leaves behind a vault that nobody needs afterward, and she has been copying the leftover IDs into a spreadsheet titled "clean up someday."

The call she needs is Delete a Vault. It removes one vault through an HTTP `DELETE` request to `/v1/vaults/{vault_id}`, with the vault's ID filled into the path. The endpoint is part of the beta API, and Anthropic's example requests for it carry the header `anthropic-beta: managed-agents-2026-04-01`, so her teardown step sends that header too.

```bash
curl https://api.anthropic.com/v1/vaults/$VAULT_ID \
    -X DELETE \
    -H 'anthropic-version: 2026-10-21' \
    -H 'anthropic-beta: managed-agents-2026-04-01' \
    -H "Authorization: Bearer $ANTHROPIC_API_KEY"
```

Priya adds this to the end of each test run, setting `VAULT_ID` to the vault that the run used.